`/content`, appended to a version's path in the Claude Enterprise Plugins API, downloads that version's files so they can be reviewed. Two related reads help to locate the right version:

```http
GET /v1/organizations/plugins/{plugin_id}/versions
GET /v1/organizations/plugins/{plugin_id}/versions/{version}
GET /v1/organizations/plugins/{plugin_id}/versions/{version}/content
```

The first returns the plugin's version history, the second looks up one version, and the third is the download.